**Size of custom tool results, documents and search results on a self-hosted server**

Custom tool results on a self-hosted Claude Managed Agents server are subject to silent truncation: long text is cut and no warning is given. Write custom tools so that they return only what the agent needs. Documents and search results carry a different risk, as large ones can end the session. Keep them small enough to fit within the model's context window.